The title and text that appear beside a link in a card on Claude's iPhone and Android apps are written by Claude, and the site's icon is the only thing the card loads. The page itself stays unloaded, and so does its image. Anthropic's changelog describes this behavior for link cards on mobile and says that it matches link cards on the web.